# Discovering a Schema with SQL in the `/explore-data` Skill

Anthropic's knowledge-work-plugins repository on GitHub contains a Data Analyst plugin, and one of its skills, `/explore-data`, profiles a table or file before analysis begins. When a data warehouse is connected, the skill supplies SQL patterns for schema discovery, which means finding out which tables exist and how they are built. Three of the patterns are written for PostgreSQL and cover the table list, column details and table sizes. A fourth is a general pattern for counting rows.

The table-listing query reads `information_schema.tables`, keeps the `public` schema, and returns each table's name and type sorted by name:

```sql
SELECT table_name, table_type
FROM information_schema.tables
WHERE table_schema = 'public'
ORDER BY table_name;
```

Once a table of interest is known, the column query describes it. It draws four fields from `information_schema.columns`: the column's name, its data type, whether it is nullable, and its default. The results are ordered by `ordinal_position`. The string `'my_table'` is a placeholder to be replaced with the real table name.

```sql
SELECT column_name, data_type, is_nullable, column_default
FROM information_schema.columns
WHERE table_name = 'my_table'
ORDER BY ordinal_position;
```

Row counts work differently. The skill labels this one a general pattern rather than a PostgreSQL query, and a single run does not cover the whole schema. To count rows for all tables, the statement is executed separately for each table, with that table's name substituted:

```sql
SELECT COUNT(*) FROM table_name
```